A system integrator wires up sensors and control software for several small factories. Browsing the Claude marketplace, he comes across a connector for industrial equipment and wonders whether it was made for people in his line of work or only for in-house factory staff.

The IronFlock listing names four audiences: engineers, production teams, system integrators and developers. His role is on the list. According to the listing, IronFlock "bridges the gap between AI and industrial operations," so that each of these groups can interact with its connected infrastructure through Claude.

In practice, that infrastructure is the industrial machines, IoT (Internet of Things) devices, edge applications and operational data that the connector links to Claude. With an IronFlock account and API key, he can work with those systems by way of the assistant.